**Debugging diary: the first response contained no answer**

I tried programmatic tool calling, the Claude API feature where Claude's sandboxed code calls my tools, using Anthropic's Python SDK quick start:

```python
client = anthropic.Anthropic()

response = client.messages.create(
    model="claude-opus-5-6",
    max_tokens=4096,
    messages=[
        {
            "role": "user",
            "content": "Query sales data for the West, East, and Central regions, then tell me which region had the highest revenue",
        }
    ],
    tools=[
        {"type": "code_execution_20260120", "name": "code_execution"},
        {
            "name": "query_database",
            "description": "Execute a SQL query against the sales database. Returns a list of rows as JSON objects.",
            "input_schema": {
                "type": "object",
                "properties": {
                    "sql": {"type": "string", "description": "SQL query to execute"}
                },
                "required": ["sql"],
            },
            "allowed_callers": ["code_execution_20260120"],
        },
    ],
)

print(response)
```

I expected the printout to name a region, and it did not. Three details in the response explained why.

The `stop_reason` was `"tool_use"`, so the request had stopped at a tool call. A `container` ID was present as well. The `tool_use` block named `query_database`, and its `caller` field identified the code execution run that had made the call.

Nothing had failed. In this example the code queries the database multiple times and aggregates what comes back, but the rows have to come from my application. When the sandboxed Python calls a tool function, execution pauses and the API returns the `tool_use` block. The code continues only after I provide the tool result.

My remaining work is to run the `sql` string from the block against the sales database and return the rows as the tool result so the code can complete. The comparison of West, East and Central comes after that.